**Q: Can I choose which model people start on when they open a new session in Claude Desktop's Code tab? I was going to do it with an environment variable in managed settings.**

Use the `model` key in your Claude Code managed settings instead. It sets a starting model ID for new local sessions in Claude Desktop, meaning sessions that run on the user's own machine. The environment variable route won't work: the `env` key in managed settings can't choose the session's model in Desktop's local, SSH, WSL, and Cowork sessions. Managed settings can go in your organization's managed settings file or be pushed through the admin console. Model restrictions such as `availableModels` are a separate setting, enforced in Desktop the same way as in the terminal CLI.